# Troubleshooting: Claude Code treats my organization's mod as a user's

**Symptom.** A plugin holding a mod (code that runs inside Claude Code) is `true` in managed `enabledPlugins`, yet it behaves as a user's. It runs among users' mods, and `prependPlugins` and `appendPlugins` skip it. With `allowManagedModsOnly` it is refused, and with `allowManagedHooksOnly` it doesn't load.

**Diagnosis.** Start a session with `claude --debug`. Search the debug log for a line beginning with the plugin's id and `is enabled by managed settings, but`, which gives the reason.

**Cause.** Enabling the plugin is one of three requirements for a mod in a local directory. Check the other two:

1. Managed settings name the marketplace as a directory by absolute path. An `extraKnownMarketplaces` entry covers this and registers the marketplace for the user.
2. The marketplace lists the plugin by a relative path, which makes Claude Code load it in place.

**Compare your layout.** The marketplace root holds `.claude-plugin/marketplace.json`. The plugin sits in a subfolder such as `plugins/acme-guard/` with `.claude-plugin/plugin.json`, `hooks/hooks.json` and `hooks/register.js`. Note the relative `source` in a correct manifest:

```json
{
  "name": "acme-tools",
  "owner": { "name": "Acme" },
  "plugins": [
    { "name": "acme-guard", "source": "./plugins/acme-guard", "description": "Acme policy mod" }
  ]
}
```

**Confirm the fix.** Under a policy that prepends your mod and sets `allowManagedModsOnly`, run `claude --debug` again on a test machine. Your mod's `hooks module` line should carry `tier prepend`. A user-installed mod should produce `refused by cc-plugin-sec-default: mods are limited to your organization's by policy (allowManagedModsOnly)`. Seeing `loaded` for that user mod's hooks module on an earlier line is expected and doesn't mean that the policy failed.